A university's platform team gives each research lab a Claude workspace and wants a report comparing each lab's cap with the institution-wide ceiling. Their draft makes a second request just to fetch the comparison figure. The Rate Limits API's workspace endpoint, `/v1/organizations/workspaces/{workspace_id}/rate_limits`, already includes it. In the default response, which contains overrides only, each limiter has four fields:

```json
{
  "type": "requests_per_minute",
  "value": 1000,
  "org_limit": 4000,
  "source": { "type": "workspace" }
}
```

`type` names the limiter and `value` is the workspace's override. `org_limit` is the organization-level value for the same limiter, so this example lab is capped at 1000 against 4000. `source` is `{"type": "workspace"}`, marking a value stored on the workspace. The report must handle `org_limit` being `null`, which happens when the organization has no configured limit for that limiter type. The request needs Admin API credentials.